Working with Lambda, API Gateway, or Step Functions on AWS, or with ECS/Fargate, ECR, and IAM, falls under one group of skills offered through the Claude plugin marketplace. The same group reaches Amazon Bedrock with Knowledge Bases and Guardrails, as well as AWS Blocks. These are the "core services" covered by the AWS Core plugin, which also handles infrastructure-as-code and databases.